Before the skills in the Orshot plugin can design, render and post, two setup steps are needed: adding a connector and signing in. The Orshot plugin is listed in the Claude marketplace and makes videos, social posts, carousels, ads and PDFs from Orshot templates. The connector it relies on is the Orshot connector, whose address is https://mcp.orshot.com/mcp.